**Following three files through a Claude Code session record**

Consider a developer signed in to Claude Code in the terminal with a Claude Enterprise account, in an organization with the Compliance API enabled. The project folder holds a 40,000-byte log, a screenshot, and a notes file. Tool calls send the log and the screenshot to the Claude API. The notes file is never sent.

Capture of this local session takes place at Anthropic, server-side, as each request arrives at the Claude API. The laptop has nothing installed for the purpose, and only requests that the client was already making are collected. That design decides the fate of each file.

*The log.* Its text reaches the Compliance API transcript through the tool result. By default a text entry in a tool result is cut at 10,000 bytes, as is each tool input, so a single entry holding the log is truncated. Up to about 1 MiB can be obtained on request. Remote sessions in the cloud follow the same limits.

*The screenshot.* Transcripts carry file contents as text only. A local session shows a placeholder for other content, whereas a remote session omits it.

*The notes file.* It never reached the API, so it is not captured. A transcript documents what Claude was asked and what it returned, not what occurred on the device. File and network activity can be seen only through tool calls and their results.

OpenTelemetry logging, the push-based alternative for Cowork and Claude Code, would describe the same work more sparsely. A file is recorded as a path, a tool input as a truncated summary, and a tool result as metadata such as size and success. Prompts and responses depend on the content-capture settings. For Claude Code, optional size-capped settings can add tool result content and file contents.